**Q: We're migrating channels and chat history into Zoom Team Chat. Which OAuth scopes do the migration endpoints take?**

Every Team Chat migration endpoint requires an admin-only granular scope, meaning the string ends in `:admin` and has no plain form. The Zoom plugin in Anthropic's knowledge-work-plugins repository lists six of them in `granular-scopes.md`.

Two are read scopes for looking up identifiers: `team_chat:read:migrated_channels:admin` gets migrated Zoom channel IDs, and `team_chat:read:migrated_users:admin` gets migrated Zoom user IDs.

The remaining four are write scopes, for migrating a chat channel, channel members, chat messages and chat message reactions in that order:

```
team_chat:write:migrate_a_chat_channel:admin
team_chat:write:migrate_channel_members:admin
team_chat:write:migrate_chat_messages:admin
team_chat:write:migrate_chat_message_reactions:admin
```